The regulatory-legal plugin's policy-redraft skill (anthropics/claude-for-legal) delivers its result as a Policy Redraft Memo, written to a new file or into the matter workspace. The new file's name follows this pattern:

```
[policy-name]-proposed-redraft-[YYYY-MM-DD].md
```

Since the skill treats its output as a proposal and not an edit, it forbids Claude from writing directly to the source policy document, meaning a file such as `[policy-name].md`.